A professor opens a pile of exams and realizes she has not yet decided how many points each kind of mistake should cost. She doubts any automated marker could score the way she would.

Pensive, which builds AI teaching assistants on Claude, designed its AI grader calibration for this case. Co-founder Yoonseok Yang said, “Often instructors start grading without a clear rubric,” a rubric being the scoring guide for an assignment. The process runs in steps. Pensive's system processes all submissions and clusters them by common mistakes. It then presents representative samples along with preliminary AI grades. The instructor modifies the rubric and gives feedback on what she sees. Through those changes she effectively teaches the AI to grade as she would.